When a pull request opened from a fork gets no automated review from Claude, the fork setting is one explanation: fork PRs are skipped unless the workflow explicitly allows them. This applies even to a workflow written to review an external contributor's PRs, if those PRs come from a fork. In Claude Code Action, the GitHub action published as `anthropics/claude-code-action@v1`, the input that lifts the skip is `allow_fork_prs`, and its value must be `true`.

```yaml
allow_fork_prs: true
```